**Slide image or live click-through for a board meeting**

How a scenario comparison will be shown to a board decides how to take it out of a Claude chat. For a picture on a slide, hover over the budget chart and use the option that copies it as an image. For presenting live and clicking from one scenario to the next in front of the room, ask Claude to make the chart into an artifact.